Two developers at a museum audio-guide company are splitting up the job of connecting a Google Cloud bucket. One prefers clicking through a web interface, and the other wants API calls.

Both routes exist for customer-owned storage on Google Cloud Storage, the Enterprise Frontier Safeguards (beta) feature that keeps a workspace's Sealed Safety Data in a bucket in your own cloud account. Setup has three parts:

1. Check your Google Cloud organization policies.
2. Create and test the bucket.
3. Use the bucket in a workspace.

Through the Claude Console, you create the bucket with Terraform and connect it in the Console. Through the Admin API, you register the bucket, create it with a Terraform file, and activate it. That Terraform file still comes from the Claude Console, so the API route includes a Console step.